**Q: Is there a way to get CoinMarketCap data into Claude without building my own integration?**

Yes. CoinMarketCap has a plugin listing in the Claude marketplace, with an "Add to Claude" option. The tagline on the listing reads "Real-time crypto market and on-chain data analysis." The listing calls the integration CoinMarketCap MCP and says that it provides professional tools for comprehensive cryptocurrency market analysis. According to the same description, those tools cover price quotes, global market metrics, technical analysis, news, on-chain metrics and derivatives data. The listing is at https://claude.com/marketplace/plugins/coinmarketcap.